**Q: Our launch template forwards the orchestrator's whole environment into each Managed Agents session container, environment key included. It works. Is it a problem?**

It is. `ANTHROPIC_ENVIRONMENT_KEY` gives access to every session in the self-hosted environment, so it must not be passed into a container that serves a single session. Keep it in the orchestrator, where the poller uses it to claim work, and remove it from the template.

The worker in the container runs on the per-session work secret alone (`ANTHROPIC_WORK_SECRET`, set from `work.secret`), provided the version is recent enough:

| Worker | Minimum version |
|---|---|
| `ant` CLI | 1.32.0 |
| Python SDK | 1.5.0 |
| TypeScript SDK | 0.125.0 |
| Go SDK | 1.72.0 |

Give each secret only to its own session's sandbox and never log it.